**Planning PRs to retire a Claude Tag Slack channel: one change or several?**

We apply Terraform on merge, and I need to know how to split the work.

**Answer:** Plan for two applies, because `anthropic_beta_claude_tag_slack_channel` has deletion protection.

1. In the first change, set `deletion_protection = false` on the resource. Usually you also turn Claude off with `enabled = false` in `settings`; with a restricted compliance configuration, leave `enabled` alone. Run `terraform apply`.
2. In the second change, delete the resource block and run `terraform apply` again.

The second apply removes the channel from Claude Tag for good, deleting its settings, sessions and memory. Between the two, check the channel in claude.ai and export any transcripts that you must keep. The Claude Tag API that these resources call is in beta and limited to Claude Enterprise organizations.